**My understanding is that Claude's sales forecast command gives several scenarios and not one number. True?**

That's right. Anthropic's Claude for sales page says the command below produces three cases: best, likely and worst.

```
/sales:forecast
```

Alongside those cases, it gives one action for each at-risk deal. Anthropic describes the output of `/sales:forecast` as arriving in the format that leadership expects and as ready for the forecast call.